Picture an agent with four sessions in progress on a self-hosted Claude Managed Agents server. A risk detection check pauses it: all four sessions halt, no new session can start, and the sandboxes belonging to all of its sessions end. An administrator later resumes the agent, yet the ended sandboxes remain gone. This is the behavior to weigh before switching on the risk detection setting called **Auto-pause**.